# Support reply: "Can I compact Claude Opus 5.6 conversations on Bedrock?"

**The ticket.** A developer's research assistant calls the Messages API through Amazon Bedrock. They want to move it to Claude Opus 5.6, keep automatic summarization of long conversations, and perhaps adopt Managed Agents later.

**The reply.**

The feature you rely on is threshold compaction, which has the API summarize older context once input tokens reach a trigger. It is in beta, and its model list depends on which Bedrock offering you call, because Amazon Bedrock and Amazon Bedrock (bedrock-runtime) are listed separately.

Amazon Bedrock has the shorter list: Claude Opus 5.5, 5, 4.8 and 4.7; Claude Sonnet 5.5 and 5; Claude Haiku 5.5; Claude Fable 5.1 and 5; and Claude Mythos 5.1 and 5. Claude Opus 5.6 is absent from it, as are Opus 4.6, Sonnet 5.6, Sonnet 4.6, Fable 5.2 and Mythos 5.2. If you stay there, Claude Opus 5.5 is the highest Opus version listed.

Amazon Bedrock (bedrock-runtime) does list the model you want. Its Messages API coverage is Claude Opus 5.6, 5.5, 5, 4.8, 4.7 and 4.6; Claude Sonnet 5.6, 5.5, 5 and 4.6; Claude Haiku 5.5; Claude Fable 5.2, 5.1 and 5; and Claude Mythos 5.2 and 5.1. The longer list doesn't fully contain the shorter one: Claude Mythos 5 appears for Amazon Bedrock and not for bedrock-runtime.

On your later plan, both Bedrock offerings list compaction for the Messages API only. Managed Agents compaction, also in beta, is listed on three platforms: the Claude API, Claude Platform on AWS and Claude Models on Google Cloud (Anthropic managed).